A perfect 10/10 score at $2,906 per 10,000 tasks was the figure that cheaper setups had to beat in an August 9, 2026 cost study of an insurance-claims agent on the Claude API. Each claim cost $0.2906 to decide, with prompt caching turned off so that no tokens were reused across turns. That result came from Opus at high effort, the uncached baseline in the saved run of the Claude Cookbook guide "Cost Optimization on the Claude API."